While measuring a Claude-based ticket router for a freelance marketplace, a developer drops declined requests from the cost total, assuming that no answer means no charge. That assumption can understate spending, because some Claude refusals are billed.

The fix is ordering. Read the token counts from the Claude API response first, test for a refusal second, and return the usage on both paths. In Python with Claude Haiku 5.5:

```python
message = client.messages.create(
    model="claude-haiku-5-5",
    max_tokens=2048,
    output_config={"effort": "low"},
    messages=[{"role": "user", "content": classification_prompt}],
)
usage = message.usage
if message.stop_reason == "refusal":
    return "", "", False, usage
```

`message.usage` gives the input and output tokens for the call, and `stop_reason == "refusal"` identifies a request that Claude declined. The early return marks the ticket as wrongly classified with `False`, yet its `usage` still reaches the code that calculates cost per classification.